Dmitri's release dashboard follows forty repositories. To add one, his code closes everything and reopens with a longer list, and his operations colleague has noticed a large number of open connections.

Push delivery in the MCP Events extension (SEP-3415, created 2026-10-05) uses one `events/stream` request per subscription, and a client MAY hold several of them open concurrently. Adding a subscription means opening another stream. Removing one means cancelling only that stream, which leaves the others running.

The connection count depends on the HTTP version. On HTTP/1.1 every stream takes up a TCP connection, so forty subscriptions use forty connections. A client with many subscriptions therefore effectively depends on HTTP/2 multiplexing. On stdio, the streams share stdout and are separated by `_meta["io.modelcontextprotocol/subscriptionId"]`. Dmitri should manage each stream individually and use HTTP/2 for the remote server.